**So once the Context7 plugin is installed in Claude Code, I can just ask about a library in plain English and it kicks in by itself?**

Yes. According to its README, the Context7 plugin, a third-party documentation plugin maintained by Upstash, works automatically when you ask Claude Code about libraries. The README gives three sample questions:

- "How do I set up authentication in Next.js 15?"
- "Show me React Server Components examples"
- "What's the Prisma syntax for relations?"

Each is an ordinary request about a library or one of its features, and none of them names Context7 or either of its tools, `resolve-library-id` and `query-docs`.